Dana, an IT administrator on a Windows laptop, is about to send forty developers the address of the company's new sign-in service for Claude Code. She first wants proof that a real person can log in, but PowerShell rejects the `curl` command she pasted.

The service is Claude apps gateway, which lets developers sign in through the corporate identity provider (IdP). Three checks confirm that it can authenticate a real user: fetch the discovery document, request a device authorization, and complete the browser sign-in.

In Windows PowerShell, bare `curl` is an alias for `Invoke-WebRequest` and rejects these flags, so Dana runs `curl.exe`:

```powershell
curl.exe -s https://claude-gateway.internal.example.com/.well-known/oauth-authorization-server | jq
curl.exe -s -X POST https://claude-gateway.internal.example.com/oauth/device_authorization | jq
```

For the third check she opens the returned `verification_uri_complete` in a browser, confirms the code, and signs in. The first check that fails locates the problem.